Leaving out a values file or a `--set` value can make Helm discard it from a Kubernetes deployment of self-hosted Claude Managed Agents. For that reason, a settings change goes out with the full set of values that the servers currently run with, including the edited values file. Work in the top directory of the archive for the release you have installed, and append those values to this command:

```bash
helm upgrade cma-server kubernetes/server/chart --namespace cma-server --wait
```